`scan_unavailable` on all of a plugin's scanned versions in the Claude Plugins API suggests that content scan results might still be unavailable, so do not upload. Keep rereading the version and listing the plugin's versions until a limit of your own, such as 1 hour. At the limit, get a new scan if no version of the plugin has ever had a `pass` or `warn` scan. If one has, try again later. With the `ce-plugins-2026-09-01` beta, the value uses hyphens.